**`client.beta.organization.analytics` (Anthropic Python SDK, beta)**

`client.beta.organization.analytics` groups the organization analytics resources of the Anthropic Python SDK, in beta. It holds fourteen resources: `summaries`, `users`, `apps.chat.projects`, `projects`, `connectors`, `plugins`, `skills`, `artifacts`, `usage`, `cost`, `usage_report`, `user_usage_report`, `cost_report` and `user_cost_report`. Every one exposes a single method, `list(**params)`, which makes a GET request to a path under /v1/organizations/analytics/.

```python
client.beta.organization.analytics.skills.list(**params)
# GET /v1/organizations/analytics/skills
```